**New to federation here. How does MCP tunnel provisioning know which service account to use when I never told it?**

You told it indirectly, through the federation rule. The setup component for MCP tunnels on Claude Platform (research preview) authenticates `setup init` with Workload Identity Federation, and it derives the service account from the rule you give in `ANTHROPIC_FEDERATION_RULE_ID`. For that reason it does not require `ANTHROPIC_SERVICE_ACCOUNT_ID` as a separate variable.

Alongside the rule ID, the command reads `ANTHROPIC_ORGANIZATION_ID`, the optional `ANTHROPIC_WORKSPACE_ID`, and exactly one of `ANTHROPIC_IDENTITY_TOKEN_FILE` or `ANTHROPIC_IDENTITY_TOKEN`. An environment with those variables and no service account ID is complete for authentication.